# How to build a low-then-high effort loop for checkable tasks

When tests or another checker can judge a result, running everything at low effort and repeating only the failures at higher effort is cheaper on the Claude API than one fixed setting. Effort is the parameter that governs how much the model thinks, calls tools and verifies itself.

In this Python sketch, `run_agent` and `tests_pass` are your own functions:

```python
def succeeded(task, result):
    if result.stop_reason == "max_tokens":
        return False
    return tests_pass(task, result)

def solve(task):
    result = run_agent(task, effort="low", max_tokens=64000)
    if succeeded(task, result):
        return result
    return run_agent(task, effort="high", max_tokens=64000)
```

1. **Start from a trustworthy checker.** Anything `tests_pass` wrongly approves escapes the second run.
2. **Give both passes a full-size cap.** `max_tokens` limits one response. Use 64,000 for agentic work, or 128,000, the maximum, when a single truncated attempt is expensive. Stream responses this large, and count `stop_reason: max_tokens` as failure.
3. **Make the first pass cheap through effort, never through the cap.** Effort is visible to the model and the cap is not. Turns cut off by a low cap are discarded but billed, most of them fail again at the same cap, and retrying at a higher cap adds the price of the wasted attempt.
4. **Allow for latency.** Each first-pass failure takes the wall-clock time of two runs.

For scale, Claude Opus 5.5 on a SWE-bench Pro subset failed 13% of tasks at `low`. Re-running those at `high` reached about 97% solved for about $0.17 USD per task, failed attempts included. Starting at `medium` gave about 97% for about $0.24 USD, and `high` throughout gave 95.3% for $0.29 USD.